It is tempting to assume that a difficult task calls for Claude's `high` effort level, but published results show otherwise in at least one case. A deep-research benchmark scored about the same at `low`, `medium` and `high`, and only the cost per task rose with the level. Whether extra thinking pays off on a particular application can be known only by measuring that application's own tasks. The measurement is called an effort sweep: replaying identical Claude API requests that differ only in `output_config.effort`, on a model that supports the setting.